**`tool_choice` default value in the Claude API**

The `tool_choice` parameter of a Messages API request governs whether Claude calls the tools that the request provides. Its default is `{"type": "auto"}`. Under that setting, a model such as Claude Opus 5.6 (`claude-opus-5-6`) determines on each turn whether to call a tool or to respond directly. This Python SDK request writes the default out explicitly:

```python
import anthropic

client = anthropic.Anthropic()
response = client.messages.create(
    model="claude-opus-5-6",
    max_tokens=4096,
    tools=[{"type": "web_search_20260209", "name": "web_search"}],
    tool_choice={"type": "auto"},
    messages=[{"role": "user", "content": "What is the latest on the Mars rover?"}],
)
```